Each time a dance studio's admin assistant handles a class sign-up PDF, Claude generates new code to pull out the fields. The owner notices a wait while the code is written, and the output looks a little different from one week to the next.

A ready-made utility script bundled in an Agent Skill fits this job. An Agent Skill pairs a `SKILL.md` instruction file with optional extra files, including executable scripts. Even where Claude could write the code itself, a pre-made script offers four advantages:

1. It is more reliable than generated code.
2. It saves tokens, because the code need not be included in context.
3. It saves time, because no code generation is required.
4. It ensures consistency across uses.

The developer writes the script once and tells Claude to run it:

```bash
python scripts/analyze_form.py input.pdf > fields.json
```